A freelancer who asks Claude to prepare an invoice gets a draft, and the decision to send it stays with the freelancer. The invoice goes out only after the user says so. This is how the SuperBooks marketplace listing describes invoice drafting through the SuperBooks connector, the link between Claude and the SuperBooks bookkeeping software for freelancers and small teams.